A sales enablement specialist wants an automated weekly message to look a certain way but struggles to describe the format in the abstract. Anthropic field marketer Adam Ward handled this by example when he built his weekly digest for account executives with Claude Code. He first outlined the goal to Claude: a weekly Slack message to each rep on what's happening in marketing and how it would help their customers. Then he wrote a fake weekly update as a template for Claude to work towards. Knowing that sales reps are action-oriented, he opened it with a "top three things for the week" list of action items, such as upcoming events or recent content to share with customers. He wrote a separate template for manager roll-ups, since managers typically want a holistic view of their team rather than just individual accounts.